**Handing work from one Claude Code project to another**

A decision made in one project sometimes matters to a second one, or a bug found in one belongs to another. In Claude Code Projects (public beta), Claude can carry a decision, a question, or a handover to Claude in a different project of yours. Pro, Max, and Ultra plans have this available. If you're on Team or Enterprise, it works only after an Owner visits claude.ai/admin-settings/projects, which is **Organization settings > Projects**, and enables **Messages between projects**.